**Asking about payments and settlements in conversation**

Questions about payments, orders, refunds or settlements can be put to Claude in natural conversation when the data belongs to a Razorpay merchant. The same conversational route covers following QR code transactions, keeping watch on payment links, looking through payout history and producing reports for settlement reconciliation. The integration that offers these abilities is the Razorpay plugin, listed in the Claude marketplace on claude.com.